**Worked example: upgrading twelve services with Claude Fable 5 subagents**

A platform team needs one library upgraded across twelve services. Claude Fable 5 acts as the orchestrator, the main agent that splits up the work, and subagents carry out the pieces.

**Step 1: encourage delegation.** Compared with prior models, Claude Fable 5 is quicker to send out parallel subagents, and using them frequently is recommended. The team starts from a two-sentence prompt:

```text
Delegate independent subtasks to subagents and keep working while they run. Intervene if a subagent goes off track or is missing relevant context.
```

**Step 2: say when delegation fits.** Explicit guidance matters, so the team adds that each service upgrade is independent and suitable for a subagent, while the final summary stays with the orchestrator.

**Step 3: avoid blocking.** The harness passes messages asynchronously. The orchestrator does not sit idle until each subagent returns, which matches the prompt's direction to keep working.

**Step 4: reuse subagents.** The team does not start a fresh subagent per service. A few long-lived ones each handle several services and keep their context between them. Retained context saves time and cost through cache reads, and the arrangement avoids being held up by the slowest subagent.

**Step 5: set effort.** Effort is the primary control on Claude Fable 5 for balancing intelligence, latency and cost. The team begins at `high`, the default choice for most tasks. Routine work, such as a plain version bump, is a fit for `medium` or `low`. The `xhigh` level is meant for the most capability-sensitive workloads, so the team holds it back for work of that kind.